# Help desk FAQ: project chats in Claude Desktop on 3P

In Claude Desktop on third-party (3P), a project chat is where Claude starts threads (tasks of the project) and reads what they write.

**My project chat says "Project chats are turned off." Did I lose my work?**
No. The message appears after an administrator turns `projectCoordinatorEnabled` off again. The chat becomes read-only, but your projects and tasks remain, and any thread at work continues. The project's scheduled tasks also keep running, unless `scheduledTasksEnabled` is `false`, which stops every scheduled task.

**The key is still `true`. Why is the project chat unusable or missing?**
Check two other settings. When Projects are hidden by `projectsEnabled` set to `false`, project chats take no messages. When `disabledBuiltinTools` lists `mcp__session_info__read_transcript`, projects have no project chat at all.

**If I delete a thread, do the files it produced disappear?**
In version 20.3155.0 or later, deleting a thread on the project's page makes the app copy the files that Claude made there to the project's folder first, and they stay in that folder. When the app can't keep them, it warns you before the deletion that the files are deleted too.

**My chat is in Manual mode. Why did a thread start without a prompt?**
The app starts a turn in the project chat by itself when a thread ends or a thread reminder comes due. From version 20.12914.0, Claude starts threads in that turn, and steers existing ones, without asking in **Manual** and **Accept edits**, unless `autoModeEnabled` is `false`.

**Does setting that key to `false` end all unprompted activity?**
Not in version 20.24353.0 or later. There Claude steers existing threads without asking regardless, from the project chat or from another thread, so one thread's report can set another to work.